Passing `option.WithAPIKey("your-api-key")` to `anthropic.NewClient` makes a Claude API client in Go use the key given in the call.

```go
client := anthropic.NewClient(
    option.WithAPIKey("your-api-key"),
)
```

The function comes from the `github.com/anthropics/anthropic-sdk-go/v2/option` package of Anthropic's Go SDK. Its use is reserved for cases where a specific key must be injected. Everywhere else, and for local development in particular, `anthropic.NewClient()` with no arguments is preferred, since it resolves credentials from the environment.